When an agent on self-hosted Claude Managed Agents needs a shell command run or a file changed, the server does not do it. A separate program picks up the work from the server and executes the tool inside one of your sandboxes. You can supply that program through the SDK or by running an `ant beta:worker` command. In either form, it is called a worker.